`PGSSLMODE=require` is set on `pg_restore` in the Kubernetes command that test-loads a self-hosted Claude Managed Agents backup. The `age` encryption tool decrypts the dump and pipes it into `pg_restore`:

```bash
age -d -i cma-backup.agekey cma_server-<old-version>.dump.age \
 | PGSSLMODE=require pg_restore -d '<connection-string-for-restored-database>' --no-owner --exit-on-error
```

Replace `cma-backup.agekey` with the path of your backup key and `cma_server-<old-version>.dump.age` with the path of your backup. The `pg_restore` that you run needs the same major version as the database server.